A Ruby developer maintaining a freight-quote marketplace automates the connection of a Google Cloud bucket. One call fails, and his handler logs only "setup failed". He thinks about placing a proxy in front of the script to capture the raw reply.

The reply is already in the error that he is discarding. His script uses the Admin API for customer-owned storage in Enterprise Frontier Safeguards (EFS, in beta), which keeps a workspace's Sealed Safety Data in your own bucket. When the API refuses such a request, the Anthropic Ruby SDK call fails with an error whose text holds the whole response body. He should log that text and look in it for `error.details.error_code`.

The Python, TypeScript, C#, Go, Java and PHP SDKs behave the same way. Rust differs: the error's text lacks the body, so you call `error_code()` on the API error.